**Which additions would flip a meeting recap tool from non-promptable to promptable?**

Any one of three. Claude Platform classifies offerings by what end customers can do, and a meeting recap becomes promptable when customers can get open-ended output in any of these ways:

- tailoring the instructions in their own words
- prompting edits to the recap
- opening a chat

A single feature is enough. For example, a field where attendees write their own directions for the recap, and get open-ended output as a result, falls under the first item. The recap stays non-promptable if only you write the instructions and end customers can't add to or change them.